Workload Authorization Grant (WAG), an OAuth-based open standard that Anthropic released in beta on December 8, 2026 (public beta for Claude Tag, private beta for Claude Managed Agents), assigns each agent a short-lived credential of its own. Anthropic describes two consequences of that design: an organization can trace each agent across its systems, and it can cut off one agent without replacing a key that the agents share.